**One extra class for a near-black "Sign up with Claude" button**

Getting light words on a `#141413` background takes no new CSS from the app. The styles for the Claude button (Claude Platform OAuth, a Beta Service that might not suit production use) read their colors from `--claude-button-fill`, `--claude-button-fill-hover`, `--claude-button-text` and `--claude-button-border`. A second class on the element replaces all four values, while the base class stays in place. That second class is `claude-button-dark`:

```html
<a class="claude-button claude-button-dark" href="/auth/claude">
  <!-- logo SVG, omitted here -->
  Sign up with Claude
</a>
```